At most 5 future cron occurrences are listed for a scheduled Claude Managed Agents deployment. Pausing does not clear them: a paused deployment still shows the times its schedule would produce if it were unpaused, just as an active one shows its own. Archiving does clear them, so a deployment with `archived_at` set has none. The Anthropic Terraform provider's `anthropic_beta_deployments` data source returns these timestamps in `items.schedule.cron.upcoming_runs_at`.